The Files API and inline request content receive equal treatment under customer-managed encryption keys (CMEK) on Claude Platform: files and attachments are encrypted with the customer's key whichever route they take. That key also encrypts message content, plus the data that the Batch API and the Skills API store at rest. One exception applies across all of these: data written before the key took effect stays under Anthropic's key.